Claude paid plans and the Claude Console are two separate Anthropic products, each designed for its own purpose. A paid plan is a subscription for chatting with Claude on the web, desktop, and mobile. The Claude Console is the developer platform that supplies API keys for building applications and integrations. Because they are distinct products, usage of the Claude API is billed separately from a paid Claude subscription. Claude Max, Ultra, and Team plans do include monthly credits for the Claude API.